**`formFields` in the AI-assisted approach**

`formFields` is the list of fields that `display_pdf` returns and that Claude inspects as step one of the AI-assisted approach in `/pdf-viewer:fill-form`, a command of Anthropic's PDF Viewer plugin. For this approach `display_pdf` is called without the elicit option, `elicit_form_inputs: true`, which belongs to the user-driven approach and prompts the user for values. Each entry in `formFields` gives a field's name, type, page and bounding box.